**Claude Code message: "This session has no saved transcript"**

The message "This session has no saved transcript — it was stopped before its first response finished" appears in Claude Code when you attach to a session that you moved to the background with `←` or `/background`. Two further conditions apply: the session stopped before running a turn of its own, and Claude Code couldn't find the conversation you moved it from. That leaves nothing to resume. The message adds that if the session was backgrounded from another conversation, that one is still intact.